**Turning Claude off in one Slack channel**

Switching Claude off in a single Slack channel from your own system takes a body with one setting in it:

```json
{"settings": {"enabled": false}}
```

The body lists just what is changing, and it goes to the update request of the Claude Tag API, `POST https://api.anthropic.com/v1/organizations/claude_tag/slack_channels/$CHANNEL_ID`. `CHANNEL_ID` stands for the `id` returned at setup, which begins with `slch_`. One exception applies: a channel shared across Slack Enterprise Grid workspaces needs other controls to keep Claude out. Organizations on Claude Enterprise have access to this beta API.